**Three files for each new React component**

A component file, a co-located test and an index re-export are what Claude is told to write, under `src/components/<Name>/`, in one of Delba de Oliveira's Claude Code skill examples:

```
1. `<Name>.tsx`: function component with a typed props interface and a default export.
2. `<Name>.test.tsx`: React Testing Library test that renders the component and asserts it mounts without throwing.
3. `index.ts`: re-export the default and any named exports.
```

The tools permitted for the job are listed as `allowed-tools: [Read, Write, Edit, Bash, Glob]`. These instructions come from the scaffold-component skill, stored at `.claude/skills/scaffold-component/SKILL.md`, which her July 22, 2026 article on verification loops uses to illustrate an embedded check.